**Q: Beyond matching dates, what must Claude have done or have in hand before Step 3 of the earnings-reviewer plugin's earnings-analysis workflow?**

The skill, from Anthropic's financial-services repository, adds a "SEARCH & ACCESS" checklist before Step 3 (Extract Key Metrics). Four items concern actions: Claude searched for "latest earnings" rather than assuming the quarter from the current date, accessed and read the actual press release, opened the actual call transcript and verified its date, and confirmed by checking dates that this is the most recent quarter. Two items concern data: full financial results such as revenue, EPS (earnings per share) and margins from the actual release, and pre-earnings consensus estimates with their source date.